A consultant keeps several Claude Code chats open in VS Code with Remote Control turned on, so she can follow them when away from her desk. One afternoon she signed out and back in to refresh her login, left for a meeting, and found the chats unreachable.

Signing out caused it. Claude Code 2.1.348 (December 15, 2026) changed signing out in VS Code to also turn off Remote Control in open chats. To restore it, she signs in and then runs this command:

```
/remote-control
```

It turns Remote Control back on. Whenever she signs out of Claude Code in VS Code, she should sign in again and run `/remote-control` before she leaves her computer, if she wants remote access to continue.